Every Friday afternoon, a calendar reminder tells Victor, a technical program manager, to stop what he's doing and prepare the retro notes and the on-call briefing. He would rather find them already drafted.

A scheduled task in Claude Cowork handles recurring work like this. Victor can create one by asking Claude to set up a scheduled task, or by opening Scheduled in the sidebar. Using the Engineering plugin's skills, his request could read:

```
Set up a scheduled task for every Friday at 3pm: run /tech-debt on the cycle that just closed and /standup on the last two weeks, write both to Platform/retros/<sprint>/, and post the handoff to #oncall-platform.
```

Each Friday at 3:00pm the task runs `/tech-debt` for the retro and `/standup` for the handoff, writes both documents to the dated retro folder, and posts the handoff to the on-call channel.